A genealogy developer has ten thousand extracted person names, many of them variants of one another. His first idea is to paste the entire list into one prompt and ask Claude which names refer to the same individual.

That approach doesn't work at this size. Entity resolution, the step that collapses name variants into canonical nodes, needs blocking first, according to the Claude Cookbook guide "Knowledge graph construction with Claude". Blocking means grouping candidates by cheap signals: same last name, overlapping tokens or embedding similarity. Claude then arbitrates only within each small block.

He can group his PERSON entities by last name, for example, and send each group as its own request. The guide's resolution prompt, which it runs on `claude-sonnet-5-5`, works unchanged on blocks of 50–100 entities.